Congratulations come first when writing to a champion who has changed jobs, and only afterward does the message gently explore the new opportunity. The tone to use is warm and congratulatory. This guidance is one row of the table that matches tone to context in the outreach formats guide, which is a reference file of the compose-outreach skill in the Common Room plugin, a partner-built plugin in Anthropic's knowledge-work-plugins repository.